"Quick deal flow slide for climate tech this month" is one way to ask for a single-slide recap of funding rounds. Other sample requests include "Summarize this week's funding in biotech", "Give me a weekly deal flow digest for AI and fintech" and "What happened in venture this week across all sectors I follow?" All four appear as example prompts for funding-digest, a skill that the partner-built S&P Global plugin provides in the anthropics/financial-services GitHub repository.